Answers that reflect a user's live business-to-business (B2B) reality instead of generic guesses are the result that the ZoomInfo plugin listing on claude.com claims for Claude. The listing attributes this grounding to the data Claude draws on while the plugin is in use, which it calls ZoomInfo's resolved context graph.